A quality technician has already written up a defect in an NCR, the plant's nonconformance report. Now the customer wants an 8D, the eight-discipline problem report, and he doesn't want to retype the opening parts.

The root-cause-capa skill in the Claude for Manufacturing plugin has Claude draft the first three disciplines from that NCR:

- **D1, Team:** names from the NCR, specifically who found the problem and who owns quality. It is a proposed team, which the owner edits.
- **D2, Problem description:** the quantified what, where, when and how many, and against which requirement.
- **D3, Interim containment:** the NCR's containment plan, set out by location, including what has already been done.

The team in D1 is only a proposal, so his next step is to get it to the owner for editing.